An animation hobbyists' collective wants an agent to tidy render folders, with the work done on its own machines instead of in the cloud. A member budgets an hour for it, expecting to download a ready-made program, paste in a key and start it.

On Claude Models on Google Cloud (Anthropic managed), the estimate is too low. Managed Agents supports self-hosted workers here, but the developer writes the worker. The pre-built workers used with self-hosted sandboxes elsewhere don't apply on this platform, and neither do the steps for environment keys. The `ant` CLI offers no substitute, since `ant beta:worker` isn't supported here.

The member should plan for a custom worker as real development work. In Python, Managed Agents is reached through the platform's beta client, `AnthropicGoogleCloud`, which authenticates with Google's Application Default Credentials.